During a code review, an engineer wants Claude's opinion on six lines in the middle of a long TypeScript file. He has been writing out descriptions like "the block near the top, after the imports," and would like something precise.

The Claude Code extension for VS Code can insert an exact line reference for him. He selects the lines in the editor and presses `Option+K` on a Mac, or `Alt+K` on Windows or Linux. The extension inserts a reference naming the file and the line range, such as:

```
@app.ts#5-10
```

That example points to lines 5 through 10 of `app.ts`. He then writes his question around the reference and sends it, without pasting the code or counting line numbers himself.